A freelance mobile developer named Tomás switches to a freshly released Claude model, and his terminal replies that the model isn't recognized and that its context size is being assumed. He starts searching for environment variables to set by hand, though he last updated his tooling weeks ago.

The warning from Claude Code can simply mean that the model is newer than the installed version of Claude Code. For that cause, the fix is one shell command:

```bash
claude update
```

Tomás then starts a session on the same model ID. Provided the updated Claude Code recognizes it, he is finished: no settings entry or variable is required, and the warning stops appearing when a session starts on that ID.